**Review my caching attempt?**

*I nested `cache_control` inside `source` alongside `media_type`, since it's about the file. We ask Claude many questions about one handbook.*

Move it up one level. For prompt caching of a PDF in the Claude Messages API, `"cache_control": {"type": "ephemeral"}` belongs on the `document` content block itself, as a sibling of `"type"` and `"source"`. The question follows in its own text block. Caching the PDF this way improves performance on repeated queries. In the Python SDK, with `pdf_data` as the base64-encoded handbook:

```python
import anthropic

client = anthropic.Anthropic()
message = client.messages.create(
    model="claude-opus-5-6",
    max_tokens=1024,
    messages=[{
        "role": "user",
        "content": [
            {
                "type": "document",
                "source": {
                    "type": "base64",
                    "media_type": "application/pdf",
                    "data": pdf_data,
                },
                "cache_control": {"type": "ephemeral"},
            },
            {"type": "text", "text": "How many vacation days do new hires get?"},
        ],
    }],
)
```